**`end_turn` and other stop reasons on a tokenless response**

`end_turn`, or a similar `stop_reason` value, means that the turn ends when a response has no `available` token in Resumable Messages, the Claude API beta that lets a request pause. Three other values read differently in that situation: with `max_tokens`, `server_timeout` or `pause_turn`, `stop_details.resumption` has a type other than `available`, such as `unavailable`. A client should also check for `model_context_window_exceeded`, another reason seen on a response with no token.